**Test plan: reconnect behavior of a Managed Agents custom tool client**

Scope: a client that executes custom tools for Claude Managed Agents, loses its connection while the session is paused, and comes back. A confirmation here means a `user.tool_confirmation` event, the client's answer to a call whose `evaluated_permission` is `ask`.

| # | State found on reconnect | Expected behavior |
|---|---|---|
| 1 | Several `session.status_idle` events in the history | The client takes the calls to answer from `stop_reason.event_ids` on the latest one. |
| 2 | A call shows `ask`, and the session's events hold the client's processed approval | The client does not confirm again. It sends only the `user.custom_tool_result`. |
| 3 | A confirmation appears in `events.list()` with no `processed_at` | The client does not count it as a confirmation. |
| 4 | The call already has a result that the client didn't send | The call is closed, so the client skips it. |
| 5 | The call's thread has terminated | The call is closed, so the client skips it. |
| 6 | The call was denied | The tool does not run, and no `user.custom_tool_result` goes out. |

Case 2 exists because approval does not change what the call displays: an approved call still reads `ask`. A client that looks at that field alone cannot tell an approved call from an unanswered one, so it has to search the events.

Cases 4 and 5 deserve a second run without any disconnect. A call can also close around the time of an approval, and the same two signs identify it.

Case 1 has a known limit. If the agent uses async tools, the latest idle event might omit a call that is waiting, so passing this case does not show that such calls are found.